Post performance, follower growth and LinkedIn account trends are the three areas of analytics that a B2B team can ask Claude to pull without leaving the conversation. Claude gets them through the Ordinal connector, available in the Claude marketplace, which works inside the user's Ordinal workspace and has `ordinal_get_analytics` in its tool list.